**As far as I know, Claude Code never retries when `context_management` gets rejected. Is there any fix on my end?**

That was true before v2.1.304, when Claude Code didn't retry this rejection. From v2.1.304 onward, it responds to the following error by sending the request one more time without the field:

```text
API Error: 400 ... context_management: Extra inputs are not permitted
```

So update Claude Code to v2.1.304 or later. `context_management` is a beta-only field enabled by the `anthropic-beta` header, so if you use a gateway that drops that header, also configure it to forward the header.